**Moving a conversation from Claude Opus 5 to Claude Opus 5.6**

A conversation on the Claude API begins with Claude Opus 5 and later continues with Claude Opus 5.6. Which thinking blocks are tested for changed `system`, `tools`, or earlier messages? Blocks from Claude Opus 5 aren't, and requests sent to Claude Opus 5 don't run the test. Blocks that Claude Opus 5.6 produced are tested when sent to it or to another model with preserved thinking. Both the block's producer and the request's target determine whether this test, the prefix check, applies.